**Q: Okay, so I submitted a batch to Zoom Scribe and I've got an ID back. Now how do I see how it's going, and how do I look at the individual files in it?**

Zoom AI Services Scribe has a separate endpoint for each, and both take `jobId` as a path parameter:

```
GET /aiservices/scribe/jobs/{jobId}
GET /aiservices/scribe/jobs/{jobId}/files
```

The first gives the job's status. As described in the Zoom plugin's Scribe API reference, it returns `job_id`, `state`, `submitted_at` and `summary`. The second lists the job's files. It accepts the query parameters `page_size` and `next_page_token`, and its response contains `files` and `next_page_token`.